Automated background coding, not interactive development, was what Spotify set out to build, so it had no need for custom user interfaces. It integrated the agent with existing workflows through deterministic pre- and post-agent actions, enabled by a flexible hooks system, while its engineers worked with Anthropic's Applied AI team to follow best practices. Spotify's three stated reasons for its selection, per Anthropic's case study, were ease of prompting, effective codebase navigation and straightforward integration with existing infrastructure. The tool it selected was Claude Code.